A board-game publisher's developer wants a before-and-after view of the wording in the shared instructions that guide Claude in Slack, plus each URL path it may call. She plans to rebuild both from the change log.

The Claude Tag Activity Feed can't supply that text. `ccr_agent_proxy_profile_updated`, the event for a Bundle change, lists `system_prompt_addendum` in `updated_fields` when instructions change, but it doesn't hold the instructions themselves. No credential event or rule event holds a secret, the text of a path prefix, or the text of a path pattern; created and updated rule events give only a number in `path_pattern_count`.

For current path text, she reads the domain entry or the credential with the Claude Tag API, a beta for Claude Enterprise organizations. A read-only credential's paths appear only in claude.ai. Earlier wording has to come from copies that she keeps herself.